Marketing and product management are two kinds of knowledge work for which plugins can be used in Claude Cowork, the agent from Anthropic that carries multi-step tasks through to deliverables. Instructions on using plugins for specific work of this sort appear in a practical guide that Anthropic published on June 5, 2026, titled "The Claude Cowork product guide."